An organization that wants its own software to supply and replace the secrets Claude uses from Slack can do so through the Claude Tag API, a beta limited to Claude Enterprise organizations. Two jobs are covered: adding a credential for an outside service, and rotating that credential's secret later. The credentials are kept in a Claude Tag Bundle, which is what allows Claude to work with services like a billing API from Slack.